# README: using this repository's agent from application code

This repository defines a Claude Managed Agents setup with the Anthropic Terraform provider (`anthropics/anthropic`).

## What Terraform does and doesn't create

Terraform manages the agent and the other resources that a session depends on. It creates no sessions, because the provider has no session resource. Application code starts each session by handing values from this configuration to an Anthropic SDK's method for creating a session.

## Values we output

| Value | Needed for a session? |
|---|---|
| The agent's `id` | Yes |
| `environment_id` | Yes |
| The agent's `version` | Optional |
| `vault_ids` | Optional |
| Memory stores to mount, as `resources` | Optional |

## Getting a request body

We follow the pattern in `examples/managed-agents/coding-agent` of the `anthropics/terraform-provider-anthropic` GitHub repository, which assembles the complete request body into one output called `session_request`. Print it with:

```bash
terraform output -raw session_request
```

The printed body is what the SDK's session-creation method receives.

## Contributing

State stays out of version control: never commit a `.tfstate` file. Ours lives in GCS under a customer-managed key. Forks that run elsewhere can use S3 with a KMS key and least-privilege IAM, or HCP Terraform, which are the other example backends for this provider's state.